Working out which approver a contract issue should go to is handled, in Claude's Commercial Legal plugin, by following an escalation matrix. That matrix is found in `~/.claude/plugins/config/claude-for-legal/commercial-legal/CLAUDE.md`. One component uses it to route the issue to the right approver and also writes a draft of the ask for that person. The component responsible is escalation-flagger.